An engineer running a nightly invoice-matching job wants a credential that belongs to the job instead of to himself, and one that works across several projects. He is a Workspace Admin in his team's Claude Platform workspace and expects that role to settle the matter.

A different role decides it. On Claude Platform, a member has an organization role as well as a role in each workspace. The organization role determines whether the member can create three kinds of key:

- service account keys
- keys for the default workspace, which every organization has
- keys scoped to the organization

His Workspace Admin role covers personal keys and legacy workspace keys in his own workspace (the Claude Code workspace excepted). For a service account key or an organization-scoped key, the thing to check is his organization role.